At a weekend hackathon, a pair building a study-group helper has two worries: starting from a blank config, and explaining odd agent behavior to a teammate who does not code. Their current debugging method is screenshots of terminal output.

The Console helps with both for Claude Managed Agents (beta). It offers named quickstart templates, which give the pair a starting point to build from. It also has a session viewer for inspecting a session without code, showing the transcript, per-tool stats, cost and threads.

To send the teammate to one exact moment, append the event's ID to the session viewer link:

```
?event={event_id}
```

The link then opens on that specific event, which saves scrolling through a long transcript.